**Q: Weird one: my Claude API call asks for a single sentiment label and sometimes comes back with no text at all. What's going on?**

Check whether your `max_tokens` is tiny. Thinking counts toward that cap, and many Claude models think by default. If the thinking uses up the allowance, the response ends before any text is written, and you'll see `stop_reason: max_tokens`.

Raise the cap enough to leave room for thinking, even though the visible answer is one word. You are billed for the tokens generated, not for the size of the cap, so unused headroom isn't charged. If your goal with the small cap was to keep costs down, lower the effort setting instead, since lower effort usually generates fewer tokens.